**Q: I assumed that when Claude cleans a dataset with Anthropic's Data Analyst plugin, it's meant to just drop the outliers. Is that right?**

No. The statistical-analysis skill in the Data Analyst plugin (anthropics/knowledge-work-plugins) says "Do NOT automatically remove outliers." Claude is told to investigate first and decide whether each outlier is a data error, a genuine extreme value or a member of a different population. Data errors, such as negative ages or timestamps in year 1970, are fixed or removed. Genuine extremes are kept, and Claude should consider robust statistics, such as the median instead of the mean. A different population, for example enterprise versus SMB customers, is segmented out and analyzed separately.